`.headers`, `.status_code`, `.url`, `.request_id`, `.retries_taken`, `.http_response` and `.elapsed` are the attributes of a `.with_raw_response` result whose access did not change between 0.x and 1.x of the `anthropic` Python SDK. All seven are plain attributes. None is ever awaited, including on `AsyncAPIResponse`, the class that async clients return in 1.x.

```python
raw = await client.messages.with_raw_response.create(...)
print(raw.status_code, raw.request_id, raw.retries_taken)
```